Nonprofits that want outside help adopting Claude can turn to a group of partners that Anthropic listed on October 26, 2026, in connection with the shortage of people with AI skills that nonprofits had reported. The organizations Anthropic said can support adoption include Vera Solutions, v4c.ai, Slalom, SapienAI, Myridius, Idealist Consulting, fusionSpan, Deloitte, Civis Analytics, The Bridgespan Group, Boston Consulting Group (BCG), and Accenture.